**Q: Our workspace has an old zero data retention arrangement. Claude Opus 5 works, but `claude-fable-5-2` gives `invalid_request_error`. Are those connected?**

Very likely. Claude Fable 5.2 requires 30-day data retention. On the Claude API, a request from an organization or workspace that lacks 30-day retention gets a 400 `invalid_request_error`.

The two models differ here. Claude Opus 5 is available under a legacy zero data retention (Legacy ZDR) arrangement, whereas Claude Fable 5.2 isn't unless Anthropic has expressly authorized it. Resolve this before any other migration step: either enable 30-day retention for the workspace, or confirm eligibility with your Anthropic account team.